The Claude Code Analytics API, which is part of Anthropic's Admin API, reports Claude Code productivity metrics for organizations that use the Claude Platform. Its data is daily and is given for each user. The metrics cover sessions, lines of code, commits, pull requests, tool acceptance, and estimated cost by model.